A competitive landscape deck can be worked through in ten stages: pick the metrics that define the industry, describe the market, map the industry's economics, profile the target company, group the competitors, visualize their positioning, examine each competitor in depth, compare them side by side, add strategic context and finish with a synthesis. That sequence, labeled Step 0 through Step 9, is the analysis workflow of the competitive-analysis skill, which Anthropic ships inside the market-researcher plugin of its anthropics/financial-services repository on GitHub.